**The Console says "Live" for my connector, but I don't see Continue with Claude yet. What do these statuses mean?**

**Answer:** **Live** means the sign-up dialog box reaches your users within about 2 hours. Test from your listing as soon as it appears. The other values in the **Sign-up with Claude** column of the connector's row in the Claude Console are:

* **Test link only:** The dialog box shows on the test page and nowhere else.
* **In review:** Anthropic is reviewing the connector.
* **Not approved:** Anthropic support can tell you why, and you can request the review again.

Keep watching that column, because Anthropic doesn't send the review result by email. Signing in with Claude is a beta service.